**Reply to a budget review: why our Claude app eval needs more runs**

*The objection.* "We already hold 320 logged inputs for the invoice-extraction app. Why discuss sizing, and why pay for repeated runs?"

*Purpose of the eval.* We intend to hill-climb, that is, to change the prompt over several rounds and score each round against the eval. Knowing this in advance, we must size the set against the change we want to detect as well as against what a reviewer can read. We would ship a prompt change worth 8 points of pass-rate. The noise floor is about `1/sqrt(n·reps)` for `n` cases and `reps` repetitions, and it belongs next to that 8. The draft plan of 30 cases run once gives about ±18 points, so several paid rounds could pass before we noticed that an 8-point win was invisible.

*Options.* Cases and reps trade off, so we price them together. One route is fifty-plus inputs with a random held-out slice. The other is fewer inputs with more reps. As a check, 80 cases × 4 reps and 40 cases × 8 reps both give a product of 320, or about ±6 points.

*If we use all 320 inputs.* The app's owner cannot be expected to read that many. The owner would read a stratified sample that covers each invoice type, and programmatic checks would carry the rest.

*What we know about the pool.* An earlier note called it "fairly balanced." We replace that impression with counts: 241 single-page invoices, 62 multi-page and 17 credit notes. Statements about an input set should rest on counts, named cases or measured scores, and these counts show which groups the sample has to reach.